The progress update block is a thinking block that Claude Opus 5.5 and other supported models place right before a tool call. With `thinking.display` set to `"updates"` on the Messages API (beta `thinking-display-updates-2026-08-18`), the text you can read in it is a summary. Treat it like any other thinking block and return the entire response in `messages`. In Python:

```python
messages.append({"role": "assistant", "content": response.content})
```

On the following request, the returned block supplies Claude with the complete note behind that summary.